Months after his team deployed a sign-in gateway for Claude Code on ECS Fargate, Tomás opens CloudWatch and finds entries dating back to the first day. He had assumed that old logs would age out by themselves.

They don't. The log group for Claude apps gateway, the private HTTPS endpoint that forwards Claude Code requests to Amazon Bedrock, gets its retention from a separate call, and without that call CloudWatch keeps the logs forever. Anthropic's worked AWS example, which is meant to be adapted and is not a supported production deployment, sets 90 days:

```bash
aws logs put-retention-policy --log-group-name /ecs/claude-gateway \
  --retention-in-days 90
```

The 90 is an example value. This group receives the gateway's stderr, which carries audit events as well as operational logs, so Tomás should align the number of days with his organization's audit retention policy.